**Summarizing spend and reading user policy from Claude**

Questions about how much was spent, or about which policy a user has, line up with admin tools in the Navan plugin's Claude marketplace listing. Spending is the subject of `expense___admin_summarizeSpend` and `expense___admin_listSpendAnalysisOptions`, and funding is the subject of `expense___admin_listCreditLineFundInformation`. For people and their policies, Navan offers `expense___admin_readUser` and the plural `expense___admin_readUsers`, along with `expense___admin_readUserPolicy`. Policies are one of the record types that the listing says can be queried and analyzed via Claude.